A RuntimeClass is the Kubernetes object that makes two selections for sandbox pods in self-hosted Claude Managed Agents: the runtime they run under and the nodes they run on. In the setup for `runc`, the standard container runtime, the class names the runtime through `handler: runc` and picks the nodes through a `scheduling` block. One object therefore covers both decisions.